**Returning `{}` from a `PreToolUse` hook**

An empty object, `{}`, returned by a `PreToolUse` hook callback in the Claude Agent SDK signals that the hook makes no decision. The tool call is then subject to normal permissions. This is the return value used on the path where a callback has inspected a call and found nothing to deny, as in this Python callback:

```python
async def protect_env_files(input_data, tool_use_id, context):
    # Empty object: no decision, normal permissions apply
    return {}
```